Editing the login metadata looks quickest to a developer at a cartography company, whose map-tile MCP server is behind an MCP tunnel in Claude Enterprise and whose identity provider is private. A colleague mentions that an in-house command-line tool reads the MCP server's `/.well-known/oauth-protected-resource` to sign in.

That detail settles the choice in favor of **Tunnel OAuth configuration**, where a connector setting holds the URLs. Any one of these conditions points to it:

- Clients on your own network read either metadata document (that one or the authorization server's) to sign in.
- You can't edit both documents.
- You prefer no tunnel hostnames in them.
- The authorization server adds its own issuer to the redirect after sign-in, as Keycloak does.

**Split metadata**, where the documents list a browser hostname and a tunnel hostname for Claude, is for teams that match none of the four.